**Q: Converted a working call to `$client->messages->raw->create(model: 'claude-opus-5-6', maxTokens: 1024, ...)` and it stopped working. All I did was insert `->raw`. What changed?**

The calling convention changed. In the Claude API PHP SDK, `->raw` is the route that returns the HTTP response, and its methods don't accept named arguments. They expect a single array. The key names are the camelCase ones you already use, so the fix is to move your arguments into brackets:

```php
$response = $client->messages->raw->create([
    'model' => 'claude-opus-5-6',
    'maxTokens' => 1024,
    'messages' => [['role' => 'user', 'content' => 'Hello']],
]);
```

The return value is now the HTTP response, so call `$response->parse()` wherever your code needs the normal message.